What do `analyzing-spreadsheets`, `processing-pdfs` and `writing-documentation` have in common? Each opens with the activity itself and then says what the activity applies to, so the capability is clear to anyone reading the name. `managing-databases` and `testing-code` are built the same way. For authors of Agent Skills, this verb + -ing style is called gerund form. Anthropic presents it as a pattern to consider for Skill names, with noun phrases and action-oriented names as acceptable alternatives.